**One of our customers has their own Claude organization and wants their usage charged there. Is that possible when the calls go through us?**

The Claude Platform feature for this is linked billing. It bills a user profile's requests to that end customer's own Claude organization.

It builds on user profiles, which let Anthropic tell each end customer's API traffic apart from your own usage and from other customers' traffic. You create one profile for the customer with `POST /v1/user_profiles`, store the `uprof_` ID it returns, and send that ID in the `anthropic-user-profile-id` header on every request you make for them. Linked billing is what to look at for charging that profile's requests to the customer's organization.